**If my PreModelSwitch script hangs or crashes, does Claude Code change the model anyway?**

The two failures have different results. A hook that hangs past its timeout blocks the switch, and for PreModelSwitch the default timeout is 30 seconds. A hook that exits with a code other than 0 or 2 and produces no valid JSON output counts as a non-blocking error, so the model switch goes ahead. The exception is hooks whose failure blocks the action, which stop the switch in that case too.

For a script meant to guard switches, exit with code 2 explicitly when something goes wrong, for example when it can't read its input, since code 2 cancels the switch. PreModelSwitch requires Claude Code v2.1.251 or later.